The two Haiku models start from opposite thinking defaults on the Claude API. Claude Haiku 5.5 (`claude-haiku-5-5`) applies adaptive thinking, where the model determines when and how much to think, whenever `thinking` is omitted; sending `thinking: {"type": "disabled"}` at `high` effort or below turns it off. Claude Haiku 4.5 (`claude-haiku-4-5-20251001`) does no thinking until the request sets `thinking`, and the one mechanism it supports is manual extended thinking, `type: enabled` with a `budget_tokens` value.